**I'm pulling our team's claude.ai chats through the Compliance API. How long does that content stick around, and where would an admin change it?**

Chats, files, and projects from claude.ai that are accessible through Anthropic's Compliance API are kept according to your organization's retention policy. A user can shorten that for their content by deleting it sooner.

The policy itself lives in claude.ai. Go to **Organization settings** and open the **Data and privacy** page, at `https://claude.ai/admin-settings/data-privacy-controls`. Before changing it, know that the same setting reaches further: a finite custom conversation retention period set there also determines how long the Compliance API stores local session transcripts from apps such as Cowork and Claude Code.